**How MCP Tunnels containers are locked down under Docker Compose**

Non-root execution, a read-only filesystem, no privilege escalation, no Linux capabilities and digest-pinned images apply to every container in the Docker Compose reference deployment of MCP Tunnels, which is in private beta. The matching settings are `user: "65532:65532"`, `read_only: true`, `no-new-privileges:true` under `security_opt`, `ALL` under `cap_drop`, and an `@sha256:` image reference. They appear on `setup`, `cloudflared` and `mcp-gateway` alike. Only the latter two, which keep running, also carry `restart: unless-stopped`. Since the file is a reference, adapting it to an organization's own security needs falls to that organization.